**`AddSource("com.anthropic.sdk.csharp*")` and the other forms of `tracer_provider`**

`AddSource("com.anthropic.sdk.csharp*")` is how C# chooses the tracer provider that gets the Anthropic SDK's spans. A tracer provider is the OpenTelemetry object that creates spans and passes them to an exporter. The equivalent is `tracer_provider` in Python, `tracerProvider` in TypeScript, Java and PHP, `option.WithTracerProvider()` in Go, and `OpenTelemetry::tracer_provider()` in Rust. The option's default is the provider that your application registered, which is why existing SDK calls need no edits to be traced.